Throttling worries the engineer behind a used-car listing site, whose agent refreshes vehicle blurbs every half hour. He wants to know which slowdowns cost him a run and which sort themselves out.

With a scheduled deployment in Claude Managed Agents (beta, header `managed-agents-2026-04-01`), an agent starts sessions on a cron schedule, and the answer depends on where the limit hits. If creating the session is rate-limited, the attempt is recorded at once as a `session_rate_limited_error` deployment run with no retry. The schedule tries again at the next scheduled occurrence. If the limit hits API calls inside a session that has already started, the session handles it itself.

Rejected attempts show up when failed runs are listed in Python:

```python
for run in client.beta.deployment_runs.list(
    deployment_id=deployment.id,
    has_error=True,
):
    print(run.created_at, run.error.type, run.error.message)
```